**Q: Just installed Claude Code. Where do I sign in?**

Sign in from the terminal, by starting Claude Code itself:

```
claude
```

When you run the `claude` command for the first time, Claude Code prompts you to log in to your Anthropic account. Starting the tool and logging in are the same step, the second of the two in Claude Code's setup. The first is installing it by following Step 1 of the Claude Code quickstart, which you've already done. Once you've logged in, Claude is available in your terminal to help with coding tasks.